**Q: Telemetry shows MCP servers failing to connect in Claude Code, but not which server or why. What am I missing?**

Two attributes on the OpenTelemetry event `claude_code.mcp_server_connection` are included only when tool details are on: `server_name`, the configured name, and `error`, the full message for a failed connection.

```bash
export OTEL_LOG_TOOL_DETAILS=1
```

Claude Code logs the event when an MCP (Model Context Protocol) server connects, disconnects, or fails to connect. Without that variable you still get `status` (`"connected"`, `"failed"`, or `"disconnected"`), `transport_type` (such as `"stdio"`, `"sse"`, or `"http"`), `server_scope` (such as `"user"`, `"project"`, or `"local"`), `duration_ms` for the connection attempt in milliseconds, `error_code` when the connection failed, and `is_plugin`, which is `true` when a plugin provides the server.